Polling guidance for the legacy Usage and Cost API, which covers `/v1/organizations/usage_report/messages` and `/v1/organizations/cost_report` for Claude Console organizations, distinguishes steady traffic from bursts. For sustained use, the API supports one poll per minute. Faster polling is acceptable for a short burst, such as downloading paginated data. A dashboard that needs frequent updates should cache the results it receives.